A science exit ticket in the `k12-lesson-plan-creation` skill, published in Anthropic's anthropics/k12-teacher-skills repository, consists of exactly one item. That item requires students to apply the day's Disciplinary Core Idea (DCI), which is the specific content idea of the lesson. They must do so using a Science and Engineering Practice (SEP) together with the lesson's Crosscutting Concept (CCC), so a single question involves all three dimensions of the learning targets.